**I turned on the memory tool and my agent still lost a requirement after compaction. Why?**

My Claude agent plans a conference over many hours. I said up front that the venue needs wheelchair access, and it later suggested one without it. The memory folder has budget notes and nothing about access.

**Answer:** The requirement was never saved. The Claude API memory tool can bring back only details that were written to memory. Compaction replaces older messages with a summary, and if that summary leaves out a detail that was never saved, the detail is lost. Tell Claude which details to save, for example in your system prompt: "Save each rule and decision for this task in memory." A saved note about access would still be readable after the compaction.